`cmms_assets_<YYYY-MM-DD>.csv` is the asset register file that Anthropic's Claude for Manufacturing plugin requests from IT as a second file alongside the maintenance export from the plant's CMMS (maintenance system). It has seven columns:

```
asset_id, asset_name, work_center, cell, make, model, install_date
```

A weekly export of this file is enough, according to the plugin's onboarding interview guide.